To record when a Claude Managed Agents session actually went idle, an application needs the time of the event and not the time of the HTTP request reporting it. That time is in the webhook payload's `created_at` field. Treating it as the send time is a mistake, since an event can be retried and each attempt happens at its own moment. For the time of a delivery attempt, read the `webhook-timestamp` header.